**Three PandaDoc Skills for the Signing Stage, Compared**

The PandaDoc plugin in the Claude marketplace lets users send proposals, quotes, contracts and NDAs they have created for e-signature and follow who has signed, all from an AI assistant. Three of its skills look at the signing stage, and the plugin's listing gives each a different job.

| Skill | Level of detail | What it produces | Action on signers |
|---|---|---|---|
| `pandadoc-engagement-tracker` | Each recipient | Who has signed, who has not, the order, and which documents have stalled | Reminds or fixes signers on request |
| `pandadoc-followup-list` | Each unsigned document | A ranking by waiting time and value, with a drafted follow-up message per document | Sends the messages as PandaDoc reminders |
| `pandadoc-signing-velocity` | The whole pipeline | Status counts, average time to sign, value in flight and stuck documents | None is described |

The engagement tracker looks at people. It follows signing progress recipient by recipient across documents that are out, and reminding or fixing a signer happens when someone asks for it.

The follow-up list looks at priorities. It sweeps everything still awaiting signature, orders the documents by how long they have waited and what they are worth, writes a message for each one, and sends the messages as reminders in a later step.

The signing velocity skill looks at totals. Its pipeline report is computed client-side, and it states both the sample size and the method, so a reader can see what an average time to sign is based on.

Slow documents show up in all three: as stalled in the tracker, as long-waiting in the follow-up ranking, and as stuck in the velocity report.